Security, state management, permissioning and the tuning of agent harnesses (the scaffolding around a model) too often consume the development cycles of teams building agents. A production agent has four needs beyond its prompt: a place to execute its code, credentials for reaching data, sessions that can be observed, and infrastructure that grows with usage. These observations, and the conclusion that infrastructure divides prototypes from production agents, come from Anthropic's Applied AI team, whose work sits between product, research and the customers who build on Claude.